**Limiting how long a subagent keeps working**

Elapsed time cannot be capped per subagent in the Claude Agent SDK, since a wall-clock deadline for subagents is among the things it lacks. The available cap counts turns: each subagent's `AgentDefinition` takes a `maxTurns` value. A different case, where the subagent has gone silent and emits no more output, is caught by a stall watchdog. That watchdog does not limit total runtime, and it is configured with `CLAUDE_ASYNC_AGENT_STALL_TIMEOUT_MS`.